**Reaching the tab list when it sits next to the text in Claude Docs**

A doc's tabs are sometimes listed alongside the text in Claude Docs, and the keyboard route there is the Tab key, pressed from the doc's toolbar. People with view-only or comment-only access land on the list directly when they press Escape in the text. Should their toolbar hold no buttons for them, pressing Tab from the panel's header works as well. Screen reader users can find this list of doc tabs by looking for the landmark named "Tabs."